**Q: Twenty years in quality, and my habit is to suspect the vendor when rejects track with the material lot and not with who ran the line. Is that how the Claude for Manufacturing supplier escape chain reasons too?**

Yes, that is the signal it uses. In step 2 of the supplier-escape-to-alternate-source chain in Anthropic's Claude for Manufacturing plugin, the `root-cause-capa` skill establishes root cause against the supplier rather than the process. The pointer is lot clustering, which the skill frames as a question: do the failures group by material lot rather than by shift, operator or machine? Grouping by lot points to a supplier cause. The resulting supplier-caused determination still has to pass Gate 1, which requires a named human owner before the chain acts on it.